**`"display": "omitted"`**

`"display": "omitted"` empties both kinds of thinking block in a Claude Messages API response, the reasoning blocks and the progress update blocks. No beta header is needed. In a stream, no thinking text is sent, so the answer starts sooner. Billing and what Claude generates stay as they would be with any other `display` value. The field is valid with the `"adaptive"` and `"enabled"` types and returns a 400 error with `"disabled"` or `"between_tools"`.

```json
"thinking": {"type": "adaptive", "display": "omitted"}
```